Search and fetch, both hosted by the evaluation harness, were the tools given to the agent in Anthropic's DeepResearch Bench II runs of Claude models; it had no shell. They worked over an Anthropic web index with nothing dated later than March 17, 2026. The benchmark's paper, its dataset, and each task's source article were filtered out, and about a quarter of fetches returned errors. The tools add no charges, so reported costs are model tokens at list prices. Counting refused attempts, the agent issued 12 to 33 searches per task.